Requests from long sessions in Claude Desktop on third-party (3P) can start failing at the provider once they pass the model's true limit. Behind a gateway, such a session compacts only when the provider's too-long error arrives unmodified, so a gateway that rewrites the error prevents compaction. The cause to look for is an overstated context window: an `inferenceModels` entry that declares a larger window, using `behavesAs` or `supports1m` with `prefer1m`, for a model that accepts less.